**How to Put Astronomer Data Agents to Work with Prompts**

Astronomer Data Agents, a Claude marketplace plugin for Apache Airflow and Astronomer, is operated largely through ordinary requests. Its skills are invoked automatically based on what the user asks, and the user can also trigger them directly. The steps below use prompts that the plugin's listing suggests. A DAG (directed acyclic graph) is Airflow's definition of a pipeline.

1. **Create a project.** Ask: "Set up a new Astro project and deploy it locally".

2. **Author a pipeline.** Ask: "Write a DAG that loads CSV files from S3 into Snowflake on a daily schedule". The listing counts a structured DAG authoring workflow with validation checkpoints among the plugin's key capabilities.

3. **Investigate a failed run.** Ask: "Debug why my etl_pipeline DAG failed last night", putting your own DAG's name in place of etl_pipeline. For this kind of problem the listing describes deep failure diagnosis with root cause analysis.

4. **Move existing DAGs to the newer Airflow version.** Ask: "Migrate my Airflow 2 DAGs to Airflow 3". The plugin offers a guided Airflow 2-to-3 migration path, which is powered by automated Ruff linting rules.

None of these prompts names a skill. Each one states the task in plain words, and automatic invocation works from that wording. A user who wants a particular skill can trigger it directly instead of relying on the prompt.